"Cooking with Claude: Building an SRE Incident Response Agent" is an Anthropic webinar that is available on demand. Its presenter is Gagan Bhat of Anthropic's Applied AI team. The session shows how to build an SRE (site reliability engineering) incident response agent with Claude Managed Agents, and the build is wired together end to end, live in the terminal.